**Only the final message comes back**

When delegated work finishes in Claude Code, the main session receives just two things: a final message, which is often the combined result of many subtasks, and some metadata. The work itself happened in a fresh, separate context window, started when Claude passed a prompt string to the Agent tool. Up to that call, the main conversation held only a name, a description and a tool list, and the longer instructions stay out of it even afterward. This mechanism is the subagent, per Anthropic's June 18, 2026 article "Steering Claude Code."